Where the sandbox runs determines whether your custom image for a self-hosted Claude Managed Agents server needs four packages or five. Searches through the worker's `grep` tool depend on ripgrep, and the base set is completed by `jq`, `curl`, and Git in version 2.38 or later. The fifth applies to Kubernetes, where the sandbox runs startup checks. Those checks rely on `nc`, which must support IPv6 along with the `-z` and `-w` options.